A truncated or absent summary with no error is the risk when threshold-based compaction runs on Claude Opus 5.6 with too small a limit. Each request that enables compaction therefore needs `max_tokens` of 16,000 or more, raised to 64,000 or more and streamed at `xhigh` or `max` effort. With on-demand compaction, the higher value goes on the summary request, and the application should handle the case where no summary returns. Compaction is a beta feature.